**We turned the controls off. Can I still see old keys and buckets a region stopped using, and in what order?**

Yes. In Google-managed data controls, the beta Claude API settings for Claude on Google Cloud's Agent Platform, the arrays of retired items are present on both the `enabled` and `disabled` forms of each control. The `cmek` (customer-managed encryption key) control has `retired_keys`, the keys that a region has retired. The `storage` (customer-owned bucket) control has `retired_buckets`, the buckets that a region has retired. Each list is sorted with the earliest `expires_at` first, so the first item is the one with the earliest expiry time.